A geriatrician joining a trial team wonders whether the study will show if the treatment works as well in older patients as in younger ones. Section 9.4.7 of the clinical-trial-protocol skill, in Anthropic's life-sciences repository, covers subgroup analyses, which explore the consistency of the treatment effect across groups of participants. Age is a pre-specified subgroup, split as <65 years versus ≥65 years. The others are sex, race/ethnicity, baseline disease severity and disease-specific subgroups, for which the examples are biomarker status, disease stage and prior treatment. The skill describes these analyses as hypothesis-generating, not confirmatory. A difference by age would give the geriatrician a question for further study, and it would not be a confirmed finding.